**Reference: where raw-schema structured outputs run, and what is retained**

Structured outputs let a request to Claude carry a JSON schema that the response must follow. Before adopting the raw JSON schema form, confirm the platform, the model and the retention terms.

**Platforms.** The feature has stable status on each of these:

- Claude API
- Amazon Bedrock, and Amazon Bedrock (bedrock-runtime)
- Claude Platform on AWS
- Claude Models on Google Cloud, in both the Anthropic managed and Google managed offerings
- Microsoft Foundry

**Models.** Supported model IDs, grouped by family:

| Family | Model IDs |
|---|---|
| Fable | `claude-fable-5-2`, `claude-fable-5-1`, `claude-fable-5` |
| Mythos | `claude-mythos-5-2`, `claude-mythos-5-1`, `claude-mythos-5`, `claude-mythos-preview` |
| Opus | `claude-opus-5-6`, `claude-opus-5-5`, `claude-opus-5`, `claude-opus-4-8`, `claude-opus-4-7`, `claude-opus-4-6`, `claude-opus-4-5-20251101` |
| Sonnet | `claude-sonnet-5-6`, `claude-sonnet-5-5`, `claude-sonnet-5`, `claude-sonnet-4-6` |
| Haiku | `claude-haiku-5-5`, `claude-haiku-4-5-20251001` |

**Data retention.** Eligibility for zero data retention (ZDR) is qualified. Neither the prompts nor Claude's outputs are stored. The one cached item is the JSON schema, kept for up to 24 hours counted from its last use. Restrictions apply to Covered Models.

Those retention terms extend to strict tool use, which is turned on by setting `strict: true` on a tool. Strict tool use runs through the same grammar pipeline as structured outputs, so a team using both features works under one set of terms.